**Worked example: three questions about one Claude application**

Suppose a developer maintains an application built on the Claude Platform. It submits some of its work through the Message Batches API, it gives Claude tools through the developer's own MCP (Model Context Protocol) servers, and it serves many end users. The developer already reviews traces in an observability platform and wants Claude requests to be visible in the same place. OpenTelemetry for the Claude Platform, which Anthropic announced as generally available, is meant for this: it lets developers trace Claude requests in the observability platform they already use.

The developer has three questions, and each matches a capability that Anthropic listed for the generally available release.

- *What happened to the batch work?* Message Batches API requests can be traced.
- *Where did a tool call go?* Tool use can be followed into the developer's MCP servers.
- *Which end user do these tokens and errors belong to?* Token usage and errors can be tracked by end user.

One check comes before setup. Anthropic says that OpenTelemetry tracing on the Claude Platform works with any OpenTelemetry-compatible tool, so the developer confirms that the existing observability platform is OpenTelemetry-compatible. For the setup itself, the developer turns to the guides that, according to Anthropic, are available from its partners.